Twelve cost codes exist at a biotech lab, so the developer of its grant-tracking app sized a table for twelve rows. The Claude cost data came back with nine coded rows and one extra row that had no code.

That shape is expected from the Usage and Cost Analytics API when a report is grouped by `tags.claude_apps[cost_code]`, which covers projects, chats, and sessions. There is one row for each tag value that has usage or cost, so idle codes don't appear, and one more row holds usage with no value. Each row's `group` carries its value:

```json
{ "tags": { "claude_apps": { "cost_code": "CC-4410" } } }
```

Amounts are in cents, so the app divides by 100 before it displays dollars. Reports with chat and session tags are currently in beta for eligible Claude Enterprise organizations.